Technicians at a regional telecom log in through an identity service that runs only on the corporate network. The tools team has routed a line-diagnostics server through its Claude Enterprise MCP (Model Context Protocol) tunnel, and nothing on the tunnel points at that identity service yet.

The identity service is the OAuth authorization server for the diagnostics server. An authorization server needs its own route, a name mapped to its internal URL, for OAuth sign-in through a tunnel in two cases: it is inside your network, or its source-IP allowlist blocks Anthropic. The telecom's service matches the first case.

Since that route doesn't exist, the standard steps for adding a custom connector in claude.ai aren't the ones to follow. The team sets up OAuth sign-in through the tunnel in place of those steps.